Some reports from a wedding venue finder stop halfway, with several venues researched and no recommendation. The developer's workaround is to restart the whole job from the first prompt.

Checking `stop_reason` explains it. The Claude API can pause a long-running web search turn and return `stop_reason: "pause_turn"`. The turn is continued by sending the paused assistant message back unchanged in a new Messages API request. In Python:

```python
tools = [{"type": "web_search_20250305", "name": "web_search", "max_uses": 10}]
response = client.messages.create(
    model="claude-opus-5-6", max_tokens=4096, messages=messages, tools=tools
)
while response.stop_reason == "pause_turn":
    messages.append({"role": "assistant", "content": response.content})
    response = client.messages.create(
        model="claude-opus-5-6", max_tokens=4096, messages=messages, tools=tools
    )
```

The resumed request belongs to the same turn, so direct searches from before the pause still count against `max_uses`. Requests that enable Resumable Messages (beta) continue with a resumption token instead.